Hana is building a preferences screen for a call center's Windows app, with tabs for sound, picture, recording and background images. She needs to know where those options live in Zoom's toolkit.

They are under `ISettingService`, one of the five Level 1 services in the Zoom Windows Meeting SDK, according to the singleton hierarchy guide in the partner-built Zoom plugin in Anthropic's knowledge-work-plugins repository. The SDK is a tree of singletons, so Hana traverses to these objects instead of constructing them.

`ISettingService` exposes seven setting contexts at Level 2: `IGeneralSettingContext`, `IAudioSettingContext`, `IVideoSettingContext`, `IRecordingSettingContext`, `IShareSettingContext`, `IStatisticSettingContext` and `IWallpaperSettingContext`. All seven are leaves, with nothing further beneath them, so each is exactly one step from the setting service. This branch is separate from `IMeetingService`, which holds the meeting controllers.